**Q: A teammate told me the Vercel connector for Claude is really just a docs lookup, so I'd still have to go somewhere else to look at my deployments and logs. Have I understood that correctly?**

No, documentation is only one of three jobs it covers. According to its Claude marketplace listing, Vercel MCP, which is Vercel's official MCP (Model Context Protocol) server, lets you search and navigate documentation, manage projects and deployments, and analyze deployment logs. The listing says these capabilities are available "all in one place." Its tool list reflects that wider scope: beside `search_vercel_documentation` it names tools such as `list_projects`, `list_deployments` and `get_deployment_events`.